Before letting an AI assistant touch the team's task list, Yuki, an operations lead at a travel booking startup, wants to know which actions are on offer. She especially wants to know whether tasks can be handled many at a time and whether removal is among them.

Her team uses Craft.io, a product management platform, and the Claude marketplace listing for its MCP (Model Context Protocol) server names the tools. Those for work items include:

```
create_item
get_item
list_items
delete_item
add_item_comment
bulk_create_items
bulk_update_items
```

The names answer both of Yuki's questions. Two bulk tools appear, `bulk_create_items` and `bulk_update_items`, and `delete_item` is on the list too. The remaining four names cover creating an item, getting one, listing items and adding a comment to an item. The listing's backlog management capability describes creating, updating and prioritizing work items across all of a user's workspaces.